**Questions and Answers: Claude Code in Money Forward's Engineering Workflow**

The answers below draw on Anthropic's case study of Money Forward, a cloud-based financial software company in Japan.

**How did Money Forward judge Claude Code for code review?**
It compared several options side by side after building an internal template that brought Claude Code into pull request (PR) workflows according to the company's style guide. Claude Code's reviews were the ones teams consistently found most useful.

**What changed for human reviewers?**
Their work became significantly easier. Developers were able to correct problems before a person looked at the PR, and that lifted overall PR quality.

**Did management push the tool on engineers?**
The case study calls the adoption bottom-up. The trial took place in a channel that any employee could follow, and the results posted there led more than 200 engineers outside the trial to request access.

**Did engineers have to change IDEs?**
They did not. Because its architecture is CLI-based, Claude Code can be used alongside VS Code, RubyMine, WebStorm and JetBrains IDEs, and this proved essential for a company with so diverse a set of editors.

**What tasks do engineers give it?**
They use it to implement complete features, refactor at large scale, automate PR review and automate onboarding.

**Has Money Forward built its own tools with Claude Code?**
It built two internal ones. Sherlock supports incident investigation by searching logs and surfacing past cases. Lumos is an AI agent that fixes Kubernetes issues automatically and submits a PR within five minutes.